`javascript_exec` is the off-by-default member of the beta browser toolset, in Anthropic's Python and TypeScript SDKs, that runs script in the page. Don't enable it unless egress rules, meaning network rules on outbound traffic, restrict the browser's connections to the hosts the task needs. A script is able to send the page's content to any address the browser can reach.